**Q: I'm new to this. After Claude answers through the API, is there some way to see how many web searches or page fetches happened for that request?**

Yes, the counts come back in the response. A Claude Messages API (`POST /v1/messages`) response has a `usage` object, and inside it is a nested object named `server_tool_use`. That object holds two numbers: `web_fetch_requests` and `web_search_requests`. In Anthropic's example response they look like this, with the other `usage` fields omitted:

```json
"usage": {
  "server_tool_use": {
    "web_fetch_requests": 2,
    "web_search_requests": 0
  }
}
```

That example reports two web fetch requests and no web search requests. The full paths to read in your code are `usage.server_tool_use.web_fetch_requests` and `usage.server_tool_use.web_search_requests`.